**Could someone paste a short curl command that counts Claude tokens on Google Cloud, the Google managed flavor? I keep mixing up the pieces.**

This pattern counts the input tokens of a single user message for `claude-opus-5-5` without creating a Message:

```bash
curl https://aiplatform.googleapis.com/v1/projects/$ANTHROPIC_VERTEX_PROJECT_ID/locations/global/publishers/anthropic/models/count-tokens:rawPredict \
    -H 'Content-Type: application/json' \
    -H "Authorization: Bearer $(gcloud auth application-default print-access-token)" \
    -d '{"anthropic_version": "2026-10-21", "model": "claude-opus-5-5", "messages": [{"content": "Hello, world", "role": "user"}]}'
```

Set `ANTHROPIC_VERTEX_PROJECT_ID` to your project before you run it. The URL ends in `count-tokens:rawPredict`, and only two headers are sent: the content type and a bearer token printed by `gcloud`. The body holds the API version as `anthropic_version`, the model ID and the `messages` array. Replace `Hello, world` with the text that you want counted.